A support bot's interface shows a green tick whenever a background job finishes, and customers complain that some ticked jobs did nothing. Omar, who wrote the MCP client, treats a finished status as success.

In the MCP Tasks Extension, `completed` also covers tool calls that succeed at the protocol level but return a tool-level error. The example in SEP-2663 (Final status, created 2026-04-27) shows such a task:

```json
{
  "jsonrpc": "2.0",
  "id": 5,
  "result": {
    "resultType": "task",
    "taskId": "786512e2-9e0d-44bd-8f29-789f820fe840",
    "status": "completed",
    "createdAt": "2025-11-25T10:30:00Z",
    "lastUpdatedAt": "2025-11-25T10:40:00Z",
    "ttlMs": 3600000,
    "result": {
      "content": [
        {
          "type": "text",
          "text": "Failed to process request: invalid input"
        }
      ],
      "isError": true
    }
  }
}
```

Omar now reads `isError` in the task's inner `result` before drawing the tick, and he displays the text when it is `true`. SEP-2663 is kept as a historical record, so he confirms details against the current MCP specification.